**`ANTHROPIC_FEDERATION_RULE_ID` and the audience match**

`ANTHROPIC_FEDERATION_RULE_ID` passes the federation rule (`fdrl_...`) to the setup component, which provisions MCP tunnels on Claude Platform (research preview) through Workload Identity Federation. Two more variables accompany it: `ANTHROPIC_ORGANIZATION_ID`, and `ANTHROPIC_IDENTITY_TOKEN`, which carries an OIDC JWT from the host's identity provider.

```bash
export ANTHROPIC_FEDERATION_RULE_ID=fdrl_...
export ANTHROPIC_ORGANIZATION_ID=00000000-0000-0000-0000-000000000000
```

The audience on that rule has to match the audience requested when the JWT is minted.